From her laptop, the fix worked. From the staging cluster, where traffic passes through an API gateway another team runs, a library-catalogue search assistant on `claude-opus-5-6` gets a new Claude API error ending `block_binding: Extra inputs are not permitted`.

The developer had set `thinking.block_binding.prefix_mismatch_behavior`, a beta setting that controls what happens to thinking blocks that fail the prefix check. It depends on this header:

```text
anthropic-beta: thinking-binding-controls-2026-08-01
```

A proxy or library between her code and the API might remove that header. Two symptoms point to this. One is the error she sees, though it can also mean thinking is off, so she should check her `thinking` type too. The other is a "bound to a different conversation" error that still says the setting requires the `thinking-binding-controls-2026-08-01` value in the `anthropic-beta` header. She should compare what the gateway sends with what she sent.